**The life of a merchant price change, stage by stage**

This sequence follows one price change through the merchant agent design in Anthropic's commerce agents guide (September 2, 2026). A merchant agent works for the business, handling tasks such as pricing, promotions, and inventory. The harness is the code that runs the agent's tools.

**Reading.** The agent looks up a listing. The harness keeps a per-session record of every ID the server has handed the model, and merchant tools accept only listing and campaign IDs the agent has actually read.

**Analysis.** If the merchant analysis subagent takes part, it reads data, but it never adds to the set of IDs the agent may write to.

**Staging.** The agent calls a write tool. An ID that was hallucinated, pasted by a user, or planted in a review is refused before it reaches the backend. A valid call produces a staged change with a server-generated ID. Merchant changes are checked on the state they would produce, against caps on price movement, discount depth, restock size, and campaign budget, and against a list of protected fields that no change may touch.

**Display.** Presentation tools, which render UI components, take IDs. The server fills in the change record itself, as it does for products and orders.

**Approval.** The change is approved through a button in the operator's portal, a confirmation in the CLI, or, on Managed Agents, the platform's own tool-approval prompt. This step routes through the maker-checker flow the business already has for that kind of change.

**Applying.** `apply_change` succeeds only for approved IDs. The guardrails run again here, using current limits and not the ones in force when the change was staged.